**The `event_ids` list on idle events under async tools**

`event_ids` on a `session.status_idle` event names the tool calls that wait on your client in Claude Managed Agents (beta). In a session created with async tools, where the agent keeps working while its calls run, this list is not a work queue. The same ID can show up in several idle events, as `E1` does here:

```text
session.status_idle        requires_action, event_ids: [E1]
session.status_running
session.status_idle        requires_action, event_ids: [E1]
```

Start each call from its own event, such as `agent.custom_tool_use`, and execute it a single time.